**Q: How do I test sending and receiving session messages in my Claude Code mod? Also, my mod sends to `{ sessionId }`, but my stub isn't seeing an object.**

A: That is expected: in a `session.send` stub, `e.to` arrives as a string even when your mod passed `{ sessionId }`. Stubs answer in Claude Code's place under `claude plugin test`, and the ones for `session.send` and `session.receive` return the event's own result rather than `{ value }`. To simulate an incoming message, fire `session.receive` from the test's `$` after registering the stubs:

```typescript
on('session.send', () => ({ isDelivered: true }))
on('session.receive', ($, e) => ({ text: e.text }))

const text = 'build finished'
await $.session.receive({ origin: { kind: 'peer-send-message' }, text })
```